After a bicycle manufacturer reorganizes, a person nobody recognizes sends its warranty-chatbot vendor an Azure tenant ID, vault URI and key name. The vendor's developer assumes that Anthropic will reject the values if they belong to someone else.

Anthropic doesn't check who owns a key. In Enterprise Frontier Safeguards (EFS) on Claude Platform, where a vendor can register an encryption key that its customer holds, the key's owner controls the encryption of that customer's data. Verification therefore falls to the vendor, and it comes before anything else.

The developer compares the Azure tenant in the values against the vendor's own records, or asks a contact at the manufacturer whom the vendor already trusts. For keys on the other clouds, the item to confirm is the AWS account or the Google Cloud project. Registration through the Claude Console or the Admin API follows only after that.